**My agent keeps failing to install packages in its Kubernetes sandbox. Did I misconfigure something?**

Probably not. This is how Anthropic's `cma-sandboxes` Helm chart works. The chart runs one self-hosted sandbox per session for Claude Managed Agents (beta), and it starts the sandbox image with a read-only root filesystem and as a non-root user. Under those two restrictions, an agent can't install packages while a session is running.

The published image is small: Alpine Linux with `bash`, `curl`, `jq`, and the `ant` CLI. If your agent needs something else, such as Python or Git, it has to be in the image beforehand, which means building your own images and pointing the chart's `image.registry` setting at them.